**Do I need a separate stream per workflow thread to catch tool calls that need my client? And must my reply say which thread it's for?**

No to both. In a Claude Managed Agents multiagent session (beta), calls from the threads of a dynamic workflow run show up on the primary thread's stream, which is the session-level event stream you already read. This covers custom tool calls, tool confirmations, and sandbox tool calls on a self-hosted sandbox.

Each such event has a `session_thread_id` naming the run's thread that made the call, so you can see where it came from. Your answer doesn't need it: reply with the `tool_use_id` or the `custom_tool_use_id` alone.